**Checklist: letting users move from standalone Claude Design to Claude**

Standalone Claude Design, at claude.ai/design, closes on December 14, 2026. Admins of Claude Team and Enterprise organizations can use this list to keep the move open for their users.

**Tell the similar names apart.**
- *Standalone Claude Design* is the product at claude.ai/design. Until it closes, its setting lives in Organization settings > Claude Design.
- *Design* is an artifact template, a starting point for creating an artifact in Claude. It lays out screens, flows and graphics as hand-editable artboards. Its setting is separate from the standalone one.
- *Design systems* is another template. It captures colors, fonts and components a single time, and Claude then applies them to new designs and new decks. Decks come from the Slides template, where users can present them, restyle them with a design system, and export them to PowerPoint.

**Know where existing work is.** Users' projects stay at claude.ai/design until the closing date. Up to 60 of them also show in the Artifacts tab, so a user with more projects than that won't see all of them there.

**Keep the right settings on.** A project or a design system that moves to Claude becomes an artifact. For users to move either kind, leave both Artifacts and Design systems turned on for the organization.

**Check custom roles.** On Enterprise plans with custom roles, the organization setting isn't enough. Each user's role needs Artifacts and Design systems too, so review the role of anyone who reports being unable to move their work.